**Q: My app is instrumented with OpenTelemetry. When Claude Code runs it through the Bash tool, it inherits the CLI's `OTEL_*` variables and exports to the same endpoint, right?**

Not from version 2.1.128 on. Claude Code 2.1.128, released May 4, 2026, stopped its subprocesses from inheriting `OTEL_*` environment variables. The change covered Bash, hooks, MCP, and LSP subprocesses. As a result, OTEL-instrumented apps run via the Bash tool no longer picked up the CLI's own OTLP endpoint, the address where Claude Code sends its telemetry. If your app, hook script, or MCP server relied on those inherited values, it needs its own OpenTelemetry configuration.